A fresh Windows terminal that still can't find `claude` after the Claude Code PATH fix has two causes to check. If the terminal is embedded in an editor, in PowerShell or CMD, it inherits the editor's PATH, and the editor itself must be quit and reopened. The change may also never have been saved. To test that in PowerShell, print the stored value and search it for `.local\bin`:

```powershell
[Environment]::GetEnvironmentVariable('PATH', 'User')
```

An absent entry means rerunning both PATH commands: the one that reads the User PATH into `$currentPath` and the `SetEnvironmentVariable` call that appends `$env:USERPROFILE\.local\bin`.